The admin screen of a school-bus routing product has a "show the agent's plan" button, and support reports three failures: on an old job that had been archived, on a fresh job where no bulk work had started, and on a job still in progress.

All three are expected with dynamic workflows in Claude Managed Agents (beta). The workflow is the plan an agent writes for a workflow run, and it is obtainable only by asking the agent in a paid turn after the work is done. It can't be retrieved from an archived session, from a session with no run yet, or while a run is still open.

The developer can disable the button in those states. A run is open from `workflow_run.created` until the `workflow_run.status_ended` with the same `workflow_run_id`. Where the workflow is out of reach, the run's events and threads are the material to work from.